Dmitri, a QA tester on a Windows laptop, has captured a picture of a broken checkout page. He has been typing out descriptions of what he sees because he doesn't know how to show a picture to a tool running in a terminal.

Claude Code accepts images in a conversation, and there are three ways to add one:

1. Drag the image and drop it into the Claude Code window.
2. Copy the image and paste it into the CLI with `Ctrl+V`, or with `Alt+V` on Windows and WSL.
3. Give Claude the path to the image file.

The third method is an ordinary message:

```text
Analyze this image: /path/to/your/image.png
```

Since Dmitri is on Windows, `Alt+V` is the paste shortcut for him to use.